Priya maintains an internal dashboard for a logistics firm. For each running agent, she wants it to show whether that agent may hand pieces of work to additional threads or has to do everything itself.

In the Claude Managed Agents beta Sessions API, the type that answers this is `BetaManagedAgentsSessionMultiagentSubagents`, which states whether the agent can spawn session threads. It takes one of two forms, and the `type` field tells them apart. `BetaManagedAgentsSessionMultiagentSubagentsEnabled` has `type: "enabled"` and means the agent can spawn session threads. `BetaManagedAgentsMultiagentSubagentsDisabled` has `type: "disabled"` and means it cannot:

```json
{"type": "disabled"}
```

Priya's dashboard reads `type` and labels each agent accordingly. She also notes that the two names are not parallel: the enabled form includes "Session" in its name, and the disabled form does not.